# Field notes for Terraform users setting up an EFS bucket

Customer-owned storage for Enterprise Frontier Safeguards (EFS, in beta) can be built on Amazon S3 with Terraform, using what the Claude Console's **Connect storage** dialog provides. The central question after any failure is whether another apply is useful.

**Applying again works**

- *The first apply died partway.* Run the same apply, and it creates whatever is missing.
- *You changed the organization ID in the command and **Test setup** failed.* Run the dialog's command again. Terraform may stop because the organization ID changed, and its message states what to add to the command.

**State comes first**

- *Your own AWS account already holds the bucket from an earlier apply.* Keep the name. Either restore the folder's state or run `terraform import`.

**Applying again is useless**

- *A different AWS account owns a bucket with the name you entered.* Terraform created nothing. Delete the storage destination (the Console's entry for the bucket), connect a new one with another bucket name, and apply with the commands that the dialog gives for it.

**The old folder is off limits**

- *The roles have fixed names such as `anthropic-efs-ingest`, and the bucket has never passed **Test setup**.* The configuration came from an earlier setup file. Anthropic doesn't accept a new bucket with such roles, and editing them won't produce a pass. Delete the storage destination, restart **Connect storage** with a new bucket name, and use the dialog's file or values in a new folder. Don't apply in the earlier folder. Afterward, the earlier roles can go if no other bucket uses them, followed by the unused bucket.